**Q: When someone clicks an action button in the Claude Agent SDK email-agent demo, do I send the template name and all the parameters back to the server? And what comes back?**

You send neither. In the demo's Actions Specification (v2), the parameters are already stored in the action instance (a template the agent filled in during the chat), so the client identifies the instance and the session over the WebSocket:

```typescript
{
  type: "execute_action",
  instanceId: string,
  sessionId: string
}
```

The server reports the outcome with this message:

```typescript
{
  type: "action_result",
  instanceId: string,
  result: ActionResult,
  sessionId: string
}
```

The `result` field holds the `ActionResult` of the execution. Both messages carry `instanceId` and `sessionId`, which lets the client match a result to the action that was clicked.